**`tunnel_domain` in the MCP tunnel proxy**

`tunnel_domain` is the proxy configuration field that holds the base domain assigned to a tunnel in MCP tunnels on Claude Platform (research preview). When it is set, route lookup strips that suffix from incoming hostnames, so the keys of the `routes` map (hostname or subdomain to upstream URL) can be bare subdomains such as `wiki`. The field is required whenever bare-subdomain keys are used. When it is empty, every `routes` key must be an exact full hostname.